Sixteen ad concepts generated in parallel from one product page is what the Advantage+ mode of QuickDesign's Smart Ad Creator offers in @quickdesign/cli. The command takes the page's address through `--product-url` and a folder through `-o`, where every completed concept lands as its own .jpg file:

```bash
quickdesign ad-creator advantage-plus --product-url <url> --wait -o ./ads
```

When only one ad is wanted, Smart Ad Creator can also turn the product URL into a single concept ad.